$258.06 is the charge for moving five seats from Standard to Premium on January 15, when 16 of January's 31 days are left. It comes from multiplying $100 by 5 seats and by 16 days, then dividing by 31, and it is billed the same day. The calculation is the Claude Help Center's illustration of prorated upgrades on a monthly Claude Team plan; tax is left out, and the monthly prices may change.